**Reading your code to identify the Claude service on Google Cloud**

Existing code can reveal which of Google Cloud's two Claude services an application calls. Find the SDK client and read its name. When `GoogleCloud` is part of the name, the application is on the Anthropic managed service. When `Vertex` is part of the name, it is on the Google managed service, and `AnthropicVertex` is a client of that kind. A client name with `GoogleCloud` in it therefore does not mean Google managed.